**`server.config` and `compose.config.yaml`**

`server.config` is the key in the server values file (`cma-server-values.yaml`) that holds server settings for self-hosted Claude Managed Agents on Kubernetes. `compose.config.yaml` is the file that holds them on Docker Compose. Chart values are a different category on Kubernetes, and they go outside `server.config`. Among the per-release upgrade changes, the items marked Kubernetes name chart values.